A backend developer at a small logistics company keeps a terminal open all day, while her team's plans, specs and notes live in a shared Notion workspace in a browser tab. She wants that material reachable from the coding assistant she already works in, and she would prefer one install over assembling separate pieces.

The Notion plugin, listed in the Claude marketplace on claude.com, covers this case. It is described as "Notion Skills + Notion MCP server packaged as a Claude Code plugin." The two parts arrive together: the Notion Skills and the Notion MCP server are bundled in a single plugin for Claude Code. Its purpose is to bring a team's Notion workspace directly into Claude Code, so once she installs it, her team's workspace is available from the same environment where she writes code.